Someone looking for review activity or review spend might first open the Claude Code analytics dashboard, which tracks developer usage, adoption and engineering velocity. Review numbers have a different home. For activity and spend on reviews, the place to look is the dedicated dashboard that belongs to Code Review, separate from the general Claude Code analytics pages.